Reading a user's own and shared mailboxes takes `Mail.Read` and `Mail.Read.Shared`, while their own and shared calendars take `Calendars.Read` and `Calendars.Read.Shared`. Files the user can access in OneDrive and SharePoint fall under `Files.Read.All`, SharePoint site content under `Sites.Read.All`, and Teams chat messages under `Chat.Read` and `ChatMessage.Read`. The profile comes from `User.Read`, and token refresh without a new prompt relies on `offline_access`. All of these are among the delegated Microsoft Graph permissions, listed alongside write permissions, that the remote Microsoft 365 connector for Claude Desktop on 3P asks a tenant administrator to approve.